**`allowedPluginMarketplaces`: symbolic links and submodules in git repositories**

`allowedPluginMarketplaces`, a Claude Desktop managed configuration key for plugin marketplaces, changed for git repositories in v18.19841.1 (2026-12-01). The app began putting a copy of each symbolic link's target where the link had been, and it fetched each such marketplace again after the update, even one pinned to a commit. A plugin is left out when its folder or manifest is a submodule, or a link that the app cannot copy. To restore such a plugin, replace those items with real files and then update the pin.